**Seeing where LlamaIndex sends its requests to Claude**

To check where queries go when running the Python notebook "Multi-document agents" (Claude Cookbook, March 2, 2024), read its output with logging at the INFO level. The tutorial's setup prints log records to standard output:

```python
import logging
import sys

logger = logging.getLogger()
logger.setLevel(logging.INFO)
logger.handlers = []
handler = logging.StreamHandler(sys.stdout)
handler.setLevel(logging.INFO)
logger.addHandler(handler)
```

Between the ReAct agent's Thought, Action and Observation steps, the line `HTTP Request: POST https://api.anthropic.com/v1/messages "HTTP/1.1 200 OK"` appears several times for a single query. Its method and URL show that LlamaIndex sends the calls as POST requests to Anthropic's `/v1/messages` endpoint.